Seat-tier, group, and organization-level spend limits are the defaults that Claude Enterprise members inherit, and they are configured in claude.ai settings. The Spend Limits API does not change them. `POST /v1/organizations/spend_limits` accepts only `scope.type: "user"`, so it cannot set a default at any of those three levels. `DELETE /v1/organizations/spend_limits/{spend_limit_id}` removes per-user overrides and cannot delete a seat-tier, group, or organization row. Both endpoints require an Enterprise Admin API key with the `write:spend_limits` scope.